A new user who needs onboarding, or anyone seeking guidance on the Markifact plugin's workflow, has a dedicated skill to turn to in Claude. It explains discovering and running marketing operations, choosing connections and accounts, and handling files. This skill is named getting-started, and it is included in the Claude marketplace plugin Ad Library by Markifact.